**No fixes before the root cause is investigated**

Investigating the root cause of a bug before attempting any fix is a requirement of a four-phase debugging method available for Claude Code. After root cause investigation, the method guides the user through pattern analysis, then hypothesis testing, and finally implementation. It is the systematic debugging methodology of Superpowers, a plugin described in the Claude marketplace as a core skills library.